**Update RBAC Group (Claude API)**

Update RBAC Group is the Claude API endpoint that changes the name of an existing RBAC Group. It is called with the POST method, and the group's ID goes in the path:

```
POST /v1/organizations/rbac_groups/{rbac_group_id}
```

The endpoint belongs to the RBAC Groups API, which is available to Claude Enterprise organizations only. It does not work on every group: a group that an identity provider provisioned, marked with source type `"scim"`, cannot be modified through the API.